Four outcomes are available when a nonconformance report (NCR) in the claude-for-manufacturing plugin classifies a problem's history. The problem may be a `first_occurrence`. It may be a repeat where the prior CAPA (corrective and preventive action) held, `recurrence_prior_capa_held`, or one where it failed, `recurrence_prior_capa_failed`. The last option is `no_searchable_history`. Every NCR must pick one of the four, and the enum that stores the choice is `recurrence`.